Samsara MCP, a Claude marketplace plugin that connects Claude to a Samsara fleet account, handles both scheduled work and alerts. For scheduling, its listing gives two examples of recurring work: a Monday safety review and a pre-dispatch check. For alerts, the listing says users can set them up for what they need to catch early, and it names hours of service violations, safety events and vehicle faults as examples.